**An earlier Slack choice survives channel setup**

People sometimes choose how Claude participates in a Slack channel before the channel is set up in Claude Tag. Such a choice can be unstored and yet remain in force. The Claude Tag API, a beta for Claude Enterprise organizations, may show nothing of it at first and then return the mode on a later read. Until then, the channel's `reply_mode` is `null` with the source `default` in a read of what applies, which shouldn't be taken to mean `automatic`.